Socratic Drill Sergeant and Legal Writing Critic are agents in the `law-student` plugin of Anthropic's Claude for Legal repository, and both stop short of doing the student's work. Socratic Drill Sergeant asks questions, takes the student's answers and pushes back on them, but it does not give the answer. Legal Writing Critic offers structural feedback on a draft and never rewrites it.

```
/law-student:socratic-drill
/law-student:legal-writing
```